**Q: Someone posted a bug with repro steps in Slack and everyone's too busy to pick it up. What exactly should I type to have Claude take it?**

Paste a prompt like this into the bug's thread, swapping in your own repository:

```text
@Claude in acme/data-pipeline, reproduce the bug in this thread, fix it, and open a draft PR. Done means CI is green and the PR links back here.
```

Claude Tag returns a draft pull request containing the fix, linked to that Slack thread and authored by the Claude GitHub App. The repository name gets the code cloned before work begins, and the last sentence tells Claude what counts as finished. The channel must have a code connection such as GitHub for this to work.